**Q: Changed our minds about a connector we blocked in claude.ai. How do we unblock it?**

The block in question is a Connector Request Block, which stops your members from asking for one directory connector in claude.ai. It doesn't expire, so something has to remove it. Three actions do:

- Calling the Delete Connector Request Block endpoint of the Connectors API (beta, Claude Enterprise organizations only).
- Approving that connector's Connector Request.
- An owner enabling the connector in claude.ai.

The last two are worth knowing about if you track blocks over time, because a block can disappear from `GET /v1/organizations/connector_request_blocks` without anyone calling the Delete endpoint.